An agent that silently picks up the session's default model counts as a deviation in the Claude Code Migration Kit, and it must be logged as one. To avoid it, each agent call during translation names its model: the reviewer model for reviewers, the implementer model for implementers, and that same implementer model for fix agents unless the signed-off Model plan specifies something else. The instruction comes from `prompts/04-translation-kickoff.md`, the kit's Step 3 prompt.